The limits on grouping by project or project tag in the Usage and Cost Analytics API restrict date range, time bucket width and number of grouped tags. They apply to a request that groups by project, by project tag, or by both. A request that only filters by project or project tag isn't subject to them. Breaking one of the limits returns a `400` error. The feature is in beta under the header `analytics-usage-cost-2026-08-24`.